**Raw Data Pipe (Zoom Video SDK for Windows)**

The Raw Data Pipe is one of two ways to render video with the Zoom Video SDK for Windows, a C++ library. The `video-sdk/windows` skill in the partner-built Zoom plugin, kept in the anthropics/knowledge-work-plugins GitHub repository, presents it as the option for advanced use cases. With the pipe, the application receives raw YUV420 frames and does the rendering itself. The other approach is the Canvas API, in which the SDK draws video directly into the application's window handle (HWND) with no YUV conversion needed.